Priya administers developer tooling at a logistics firm where engineers reach AWS through the company's single sign-on. They run Claude Code on Amazon Bedrock, and she keeps getting messages from people whose work stopped because their AWS login ran out. She wants Claude Code to obtain fresh credentials by itself.

Claude Code supports automatic credential refresh for AWS SSO and for corporate identity providers. It is configured with two settings in the Claude Code settings file, and they fire under different conditions. `awsAuthRefresh` runs its command only when Claude Code finds the AWS credentials expired. `awsCredentialExport` runs its command at session start and at every credential reload, even while the credentials in the AWS default credential provider chain remain valid. Priya's problem is expiry, so `awsAuthRefresh` matches it. A team that needs cross-account credentials different from what the default chain resolves would choose `awsCredentialExport`.